A month after launch, a business analyst finds that a new agent costs more than it saves and is asked whether to shut it off. ABC Legal's experience with Claude Managed Agents, reported in Anthropic's August 17, 2026 customer story, offers a comparison. The legal document delivery company's agents follow a J-curve. They often start underwater while they are new and running larger models, then flip positive as the team writes evals, moves to cheaper and faster models, and trims tokens.

ABC Legal watches this with an efficiency ratio, meaning the value an agent delivers measured against what it costs to run. The numbers come from the agents themselves: on each run, every Managed Agent reports its own value back to a data warehouse, in hours and dollars.